`strictPluginOnlyCustomization` is a Claude Code setting that blocks skills, agents, hooks, and MCP servers coming from user and project sources. Its scope is managed settings only, meaning the settings an organization deploys, so it doesn't belong in `~/.claude/settings.json`, `.claude/settings.json`, or `.claude/settings.local.json`. The key is unset by default, and in that state Claude Code locks none of the four kinds of customization.